**Worked example: two lawyers, one setup skill**

The cold-start-interview skill in the corporate-legal plugin (Anthropic's claude-for-legal repository) describes two lawyers to show why its interview is modular. It holds that corporate counsel roles vary more than almost any other in-house function. One is a solo general counsel at a 50-person startup who runs M&A, manages the cap table and is secretary to the board. The other is a Fortune 500 corporate counsel who might own nothing beyond §16 filings and the disclosure committee process.

**Fresh install.** Both run `/corporate-legal:cold-start-interview`. The skill identifies which of M&A, Board & Secretary, Public Company and Entity Management apply to each person, asks targeted questions for the active modules, and writes only those sections to the plugin config.

**Company facts.** Each lawyer's practice setting, company name, industry, what the company sells, size, jurisdictions, regulators, risk appetite and escalation names go in the shared claude-for-legal company profile and are not to be re-asked once it exists. Playbook positions, review framework, house style and supervision model remain per-plugin questions.

**Later runs.** The skill is also meant for a CLAUDE.md that still shows `[PLACEHOLDER]` markers, a new deal, an integration re-check or a module refresh. Suppose the startup lawyer opens a transaction and the Fortune 500 lawyer updates one area:

```
/corporate-legal:cold-start-interview --new-deal
/corporate-legal:cold-start-interview --module public
```

The first command skips house setup for per-deal context and works for the M&A module only. The second adds or refreshes that single module; `m&a`, `board` and `entities` are the other values. Either lawyer could also pass `--check-integrations`, or `--redo`, which re-interviews fully and overwrites every section.